Rosa runs operations at a wholesale bakery supplier, and she wants her order system and her accounting system to share data so that nobody retypes invoices. Her one developer already works with Claude, and Rosa asks whether there is a ready-made add-on for this kind of connection work.

One candidate is Versori Skills, a plugin made by Versori and listed in the Claude marketplace on claude.com. It fits her question because its subject is data integrations: it provides skills for building them using the Versori platform and the versori-run SDK. An SDK is a software development kit, the library that developers write their code against.

Her developer can find the listing at https://claude.com/marketplace/plugins/versori-skills. The skills are tied to Versori's own tooling, so the integration would be built with the Versori platform and versori-run.